Switching an agent from `claude-sonnet-4-6` to `claude-sonnet-5-6` changes nothing about the maturity of the process that picks up its sessions in a self-hosted sandbox. Every model carries the same status here, which is beta. The component in question is the prebuilt self-hosted worker of Claude Managed Agents, which polls for queued work either continuously or after a webhook fires. Anyone looking for a model on which these workers have left beta will not find one.